Developers on AWS, Google Cloud, Microsoft Foundry, or the Claude API each had one listed platform where later Messages API requests could carry only new messages. For AWS it was Claude Platform on AWS. For Google Cloud it was Claude Models on Google Cloud (Anthropic managed). For Microsoft it was Claude in Microsoft Foundry, and the Claude API completed the set of four. These platforms were named on November 2, 2026 for the message threads beta (`message-threads-2026-08-12`).